`claude --debug` starts Claude Code in debug mode, which the plugin-dev hook-development skill recommends for debugging hooks, the automations that execute in response to Claude Code events. The skill names four things to look for in this mode: hook registration, execution logs, input/output JSON, and timing information.

```bash
claude --debug
```